**Exact JSON for the wait tool?**

Claude Messages API, async tools. What goes in `tools` so Claude can wait for a slow call?

Add this entry beside your custom tools:

```json
{ "type": "wait_20261101", "name": "wait", "max_wait_seconds": 600 }
```

Two of the fields are fixed: `type` is always `wait_20261101`, and `name` is always `wait`. The third, `max_wait_seconds`, is optional, and `600` is only an example value. Claude calls this tool when it has nothing else to do or say until the result of a running call arrives, and your application answers the call. Async tools need no beta header of their own, but the model has to support them. Claude Opus 4.8 and newer models do, while an older model returns a 400 error for a request that has the wait tool.